**Q: Where are the arguments for Anthropic's Terraform resources listed? I assumed they mirror the Claude API reference field for field.**

**A:** That assumption isn't safe. In the Anthropic Terraform provider (`anthropics/anthropic`, in beta), a resource's arguments can have a different shape from the corresponding Claude API request body, so don't paste API bodies into HCL. An agent's `tools` show the difference, since each entry is keyed by its type:

```hcl
{ agent_toolset_20260401 = {} }
```

Look up arguments on the resource's own page on the Terraform Registry, or in `docs/resources/` of the `anthropics/terraform-provider-anthropic` repository on GitHub. That repository also has an `examples/` directory of working configurations, which makes a better starting point than an API payload.